Seeing **Custom tier** in the Claude Console, an engineer at a crop-monitoring company concludes that the field-report summarizer has no monthly ceiling. The company runs it on Claude Models on Google Cloud (Anthropic managed), and there the conclusion doesn't follow.

On that platform, and on Claude Platform on AWS, the Console shows Custom tier for every organization regardless of its usage tier. The monthly spend caps still apply on both: $500 USD for Start, $1,000 USD for Build and $200,000 USD for Scale. A spend cap is the maximum the organization can spend on the API in a calendar month.

The engineer should budget as though a cap is in force. Some details work differently on each of these platforms, including how spend is counted and how to raise the cap, so those need checking for the platform in use.